`injection_location` switches substitution off for a request part without cleaning that part. On a Claude Managed Agents `environment_variable` vault credential, sandbox code holds an opaque placeholder in place of the secret. With `{"header": true, "body": false}`, a placeholder in a header becomes the real value at egress, while a placeholder in the body is neither substituted nor stripped. The third-party service receives that literal opaque string in the body.